A reviewer needs to know which playbook was applied to a SaaS agreement, so the output of the review states the company's side. Buying a vendor's platform calls for the `### Purchasing-side playbook` section of the config, and selling the company's own SaaS to a customer calls for `### Sales-side playbook`. Unclear cases such as white-label deals or reseller arrangements prompt a question: "Which side is [company] on for this agreement — vendor or customer?" Settling this before the playbook is applied is a step in saas-msa-review, a skill in Anthropic's claude-for-legal repository.